**Following magic link sign-ins: request, success, failure**

Asking for a sign-in email, signing in with it, and failing to sign in are separate events in Anthropic's Compliance API activity feed. The email request is typed `magic_link_login_initiated`, and it marks only that the email was asked for. A completed sign-in is typed `magic_link_login_succeeded`, and an unsuccessful attempt is typed `magic_link_login_failed`. For example, this call lists only the failed attempts:

```
GET /v1/compliance/activities?activity_types[]=magic_link_login_failed
```